**I'm fairly new to Claude and learned the Python SDK on a late 0.x release. Is what I learned obsolete now that there's a 1.x?**

Most of it carries over. Anthropic kept `anthropic` 1.x intentionally close to the last 0.x release: no method was restructured, and you don't have to adopt any new pattern.

What 1.x did do is delete surface that had been deprecated for a long time, so code leaning on that needs edits. The Text Completions API (`completions.create`, `HUMAN_PROMPT`, `AI_PROMPT`) is one removed example. Two other differences matter: the HTTP layer is now `httpx2`, a maintained fork of `httpx`, and Python 3.10 is the minimum version.